A new teammate joins a project that summarizes podcast transcripts with Claude in Microsoft Foundry. She copies a secret from an old chat message into her local settings, runs the summarizer, and gets `401 Unauthorized`.

On Claude in Microsoft Foundry, `401 Unauthorized` and `Invalid API key` are authentication errors. For an application that authenticates with an API key, the fix is to verify that the key is correct. The key can be found in the Foundry portal: go to **Build** > **Models**, open the deployment, and look at its **Details** tab.

She compares the key on that tab with the value in her settings and replaces her copy if they differ. An application that authenticates with Microsoft Entra ID has a different check for the same error, which is whether its access token is valid and unexpired.